**Q: A user's upload to Claude got refused during a failure, though we run Inference hooks fail open and never enabled file checks. Is that possible?**

Yes. The normal rule under **Failure handling** in Claude Enterprise Inference hooks is that **Allow the request** (fail open) lets a file proceed and **Block the request** (fail closed) refuses it when your AI security server can't deliver a verdict. Some failures break that pattern: a file can be refused under either setting, even when file checks, a beta feature, are off.

An exception also exists in the other direction. If Anthropic can't read whether your organization may use Inference hooks, a file proceeds unchecked under **Block the request**, and your size limit doesn't apply.